https://support.claude.com/en/articles/9015913-how-to-get-support is the page through which Claude Platform customers reach Anthropic support about linked cloud accounts, meaning AWS accounts, Google Cloud projects, or Azure subscriptions linked in the Verification Portal. For general help with such an account, support is an alternative to your Anthropic account team, and you can contact either one. Some specific portal messages name only one of the two contacts, so follow the fix for your message where one exists.